Exit multiple is the common axis in a set of four two-way tables that test how sensitive private equity returns are. It is crossed with entry multiple (the template pairs exits of 6x to 10x with entries of 7x to 10x), with EBITDA growth at fixed entry, with leverage at fixed entry and growth, and with hold period. Each cell carries two numbers written as "IRR / MOIC", meaning internal rate of return and multiple on invested capital. Claude builds these matrices under the returns-analysis skill in Anthropic's GitHub repository anthropics/financial-services.